grafana-cloud-mcp-tools is included in the Grafana Cloud plugin, which is listed in the Claude plugin marketplace. The listing says it is for connecting to the Grafana Cloud MCP (Model Context Protocol) server and using it effectively. That use includes natural-language Grafana Assistant questions and observability investigations. Setup and OAuth authorization are among the topics it covers.